A front-end developer, Kwame, builds booking pages for a theater. His automated pull request reviews cover bugs and team guidelines, but he also wants them to check whether the pages are accessible.

The Code Review Plugin in Anthropic's claude-plugins-official repository can be pointed at new concerns. Its `/code-review` command launches four parallel agents: two for compliance with CLAUDE.md guideline files, one for obvious bugs and one for git history. The review focus is customized by editing the command file `commands/code-review.md` to add agent tasks or modify existing ones.

The plugin's README names four kinds of additions: security-focused agents, performance analysis agents, accessibility checking agents and documentation quality checks. Kwame would open `commands/code-review.md` and add an accessibility checking agent to the tasks there.